**When a Claude API External Storage delete takes effect immediately**

Whether a registered bucket can be deleted right away depends on its state. In the Claude API's External Storage beta, immediate deletion applies when the storage is pending configuration, available, or active but never attached, provided that no Enterprise Frontier Safeguards workspace policy lists it. In other cases the request receives a 400 response that explains the next step. These rules belong to the Delete External Storage endpoint:

```
DELETE /v1/organizations/external_storage/{external_storage_id}
```